Lucas maintains the managed settings for a university lab whose machines run a mix of Claude Code versions. He shortened the list of plugins allowed to push messages into sessions, and the older machines refused the entire list.

That list is the managed-only `allowedChannelPlugins` array, and an entry has two possible forms. The object form carries `marketplace` and `plugin` strings:

```json
{ "marketplace": "claude-plugins-official", "plugin": "telegram" }
```

The shorter form is a `"plugin@marketplace"` string, which Claude Code treats as the equivalent object:

```json
"telegram@claude-plugins-official"
```

String entries require Claude Code v2.1.267 or later. An earlier version that finds one rejects the whole `allowedChannelPlugins` value, including any object entries beside it. Until every lab machine reaches v2.1.267, Lucas should write all entries as objects.